A technical writer, Gareth, needs to document dozens of endpoints for a plugin. The vendor's website already explains them well, so he considers copying those pages, or at least rewording them sentence by sentence.

The contributing guidelines of anthropics/claude-tag-plugins, the repository of plugins that connect @claude to SaaS services, forbid the copying and warn about the rewording. Reference docs, the files in a plugin's `references/` folder, must be original summaries of the vendor API and not verbatim copies of vendor documentation. The reason given is that vendor docs, such as those of Atlassian, Salesforce and Snowflake among others, carry restrictive terms, and "even substantial paraphrase can be an issue."

The instruction for contributors is to summarise the shape of the API in their own words. Gareth writes his catalog as a new summary instead of following the vendor's text.